`client.messages.with_raw_response.create()` in the `anthropic` Python SDK sends a Messages API request and returns a raw response object. Calling `raw.parse()` gives the message, and `raw.http_response.request.headers["traceparent"]` gives the trace-context header the SDK attached to the request. The raw form is needed only to see that header: a plain `client.messages.create()` produces the same OpenTelemetry span. SDK tracing is in beta.

```python
raw = client.messages.with_raw_response.create(
    model="claude-sonnet-5-5",
    max_tokens=100,
    messages=[{"role": "user", "content": "In one word, what is the capital of France?"}],
)
message = raw.parse()
print(message.content[0].text)
print(raw.http_response.request.headers["traceparent"])
```